**Literal `\e]8;;` showing in the Claude Code status line**

Characters such as `\e]8;;` displayed as plain text in Claude Code's status line mean that an escape sequence, such as one for an OSC 8 link, was printed literally. How the script prints the string matters here. A script that uses `echo -e` should change to a command with more reliable escape handling, which is `printf '%b'`. With the string stored in a shell variable named `line`:

```bash
# instead of: echo -e "$line"
printf '%b' "$line"
```